# Restoring a removed plugin to a Claude Tag Bundle

A Claude Tag Bundle's plugin list treats existing and new plugins differently. The Claude Tag API, in beta for Claude Enterprise organizations (header `experimental-claude-tag-2026-10-21`), checks only plugins that the Bundle doesn't hold. Once removed, a plugin faces those checks on its return. Restoration needs an organization with no restriction on changes, plus every condition for adding. A failed condition produces `400` with `plugin_not_available`.

Some conditions concern origin. Your organization must own the plugin or Anthropic must publish it, which excludes a member's own plugin. Content scanning must not be withholding it. For a marketplace that Anthropic publishes, your organization must not have hidden it, and certain plugins need the marketplace added or an approval in claude.ai first.

Skills matter too. With skills turned off in claude.ai, additions fail except for plugins Anthropic publishes for Claude Tag.

The remaining conditions concern settings. A group-level installation setting blocks the plugin, and so does an administrator's `not_available` on it. When the plugin lacks an organization-wide setting, an administrator's `not_available` as the marketplace default also blocks it. A `not_available` that appears only because no one chose a setting is harmless.

Consider an organization-owned plugin dropped by mistake from three Bundles, where one group has its own setting for it:

1. Write down the group setting and any `not_available` settings.
2. Clear those that block adding, knowing more members may gain the plugin.
3. Add it to each Bundle with Update Bundle Plugins, sending the current list plus the plugin.
4. Put the recorded settings back after all three Bundles hold it.